In the second round of a sell-side M&A process, buyers are asked for more than they supplied in their indication of interest (IOI). They receive the draft purchase agreement (SPA/APA) with a request to mark it up, and committed financing letters are now required. They are also told which confirmatory diligence is expected and how long any exclusivity period lasts and on what conditions. These additions define the final bid letter in process-letter, a skill from the Investment Banking plugin in Anthropic's GitHub repository anthropics/financial-services.